An on-call engineer for a weather-alert service wants to know whether a small fix to the agent server justifies waking the database administrator and announcing downtime. The first two parts of the version number match what is already installed.

In self-hosted Claude Managed Agents, a release in which only the third number changes is a patch release, and it carries no migration, meaning no change to the database schema. Two pieces of the full upgrade can be skipped as a result: the backup, and the per-release change lists headed "From" plus a version number.

Whether downtime disappears depends on the platform. On Kubernetes, the servers can keep running during a patch upgrade. That allowance is specific to Kubernetes, so a Docker Compose deployment still plans for the server to be unavailable during the switch.